Adding Compliance API scopes to the plan for a key changes who has to create it under Centralized Management. With group scopes alone, a key that spans all organizations under the parent can be created or deleted on admin.claude.com by a parent organization owner or admin. Either role can also create the parent-level `read:analytics` key. Once Compliance API scopes are involved, the role required to create or delete the key is parent organization owner.